**Q: FullEnrich plugin skills: nine of them, and the CRM one needs its own MCP connection, right?**

Right on both counts. The FullEnrich plugin in the Claude marketplace includes 9 guided skills. They cover prospecting, CSV enrichment, outreach, sequences, meeting prep, talent sourcing, lookalikes, org charts, and CRM orchestration. The last one differs from the rest: its listing calls it "optional orchestration of a separately connected CRM MCP." So the plugin can orchestrate a CRM MCP, but that CRM MCP is something you connect separately, and using it is optional.